Endor Labs AI Governance uses the Claude Compliance API, Anthropic's interface for security and compliance platforms, to pull Claude Enterprise users, roles, and groups. With that information it attributes Claude Code activity to real developer identities. Security teams can then apply role- and group-aware guardrails across their AI coding agents. Endor Labs provides a setup guide for the integration.